Two receptionists at a veterinary clinic share the front desk PC. Ana signs out at noon, and Ben signs in with his own accounts. He notices that Claude in Outlook searches his mailbox without ever asking, though he never allowed that.

Ben inherited Ana's choice. The Claude for Outlook add-in saves three things on the device and not with an account: the "Always allow mailbox search" switch, the "Always allow" choices (such as one for a connector), and the permission mode. They remain in place for whoever uses the add-in there next, even under another Claude account or another Microsoft 365 account. Signing out does not clear them.

To be asked again before searches, Ben turns off "Always allow mailbox search" in Settings. That clears mailbox search only, so the permission mode and any connectors Ana allowed have to be handled separately.